An engineering consultancy bills clients for the Claude work done on their bridges and tunnels. Staff keep each job in its own claude.ai project under the firm's Claude Enterprise organization, and a developer currently asks them to estimate their share. The firm's software arm separately has a Claude Console organization.

For a Claude Enterprise organization, the Usage and Cost Analytics API (beta) breaks down both cost and token usage by claude.ai project and project tag. That gives the chargeback figures, meaning the amount to assign to each job. Project chargeback is an Enterprise use.

The developer can still write one integration for both organizations. Console and Enterprise share the same endpoints, parameters and response fields. The credential differs: a `read:analytics` key for Enterprise, and a Console Admin API key or another Admin API credential for Console.